**Getting a token for Claude API service account management**

Before calling anything under `/v1/organizations/service_accounts`, a caller needs an OAuth access token scoped to `org:admin`, because the Service Accounts endpoints of the Claude API turn away Admin API keys. Two routes lead to such a token. The first goes through a rule for workload identity federation, abbreviated WIF. The second is a login from the command line that names the scope explicitly:

```
ant auth login --scope org:admin
```